**Q: What does the feature-risk-assessment skill in claude-for-legal actually hand me at the end? Slides?**

You get a standalone document of 2-4 pages. The feature-risk-assessment skill belongs to the product-legal plugin in Anthropic's claude-for-legal repository, and it is used when a single feature or product area needs deeper analysis than a row in a launch review. The skill describes its output this way: "Not a slide deck, not a memo to file — a decision document someone reads and then decides." The intended reader is a person who has to choose a path for the feature. As with everything from the product-legal plugin, the document is a draft for attorney review and not a legal conclusion.